# Pre-release checklist: installing Agent SDK applications on new machines

Applications built on the Claude Agent SDK depend on a Claude Code CLI that the SDK can find and is willing to run. Check these items before shipping an install script or upgrading a dependency.

**Python on Windows**

- [ ] Note the `claude-agent-sdk` version. Before 0.2.124, the SDK spawned `.bat` and `.cmd` scripts through `cmd.exe` with no check. A setup that relied on a batch script will meet the `Refusing to execute batch script` error, a `CLIConnectionError`, once it is upgraded.
- [ ] Search the code for `ClaudeAgentOptions(cli_path=...)`. A value that is a `.bat` or `.cmd` file, such as npm's `claude.cmd` shim, is the first trigger for the refusal. Change it to a `claude.exe` or remove it.
- [ ] Confirm that a bundled or native `claude.exe` exists. Having neither is the second trigger, as with a source install on ARM64 Windows where `PATH` offers only the npm shim.
- [ ] To obtain a native executable, run `irm https://claude.ai/install.ps1 | iex` in PowerShell. On x64 Windows, installing the `claude-agent-sdk` wheel also works, since it bundles `claude.exe`.
- [ ] Remember that a set `cli_path` turns discovery off. A fresh native install has no effect until that option is updated or removed.

**TypeScript**

- [ ] Make sure the install of `@anthropic-ai/claude-agent-sdk` doesn't skip optional dependencies. Skipping them is the most frequent reason the bundled platform package is missing, reported as `Native CLI binary for <platform>-<arch> not found`.
- [ ] If that message appears, reinstall with optional dependencies included, or point `pathToClaudeCodeExecutable` at a native install.
- [ ] Treat single-file executables built with `bun build --compile` separately, because there the identical message has its own cause and fix.